**The `results_url` property and the Console alternative**

`results_url`, a property of the Message Batch object in the Claude Message Batches API, gives the location from which the batch's results can be downloaded. In the response to creating a batch it is `null`. The Console offers a second download route, which is available only if your organization's permissions allow it. Since results can be large, streaming them is preferable to downloading them all at once.